**Getting cosine similarity from one NumPy call**

A plain dot product is enough to score how similar two texts are when their embedding vectors come from Voyage AI. With NumPy imported as `np` and the two vectors stored in `embd1` and `embd2`, the calculation is one line of Python:

```python
similarity = np.dot(embd1, embd2)
```

The result can be read as cosine similarity, a popular measure of relatedness between embeddings. The Claude Cookbooks embeddings guide (`third_party/VoyageAI/how_to_create_embeddings.md`) gives the reason: the two measures are essentially the same for vectors normalized to length 1, which is how Voyage embeddings are normalized.